**Q: I heard Claude Code always phones home to Datadog. We're on Amazon Bedrock. Must I allow `http-intake.logs.us5.datadoghq.com`?**

No. Claude Code sends operational telemetry events to that host only when the CLI uses the Anthropic API or an LLM gateway at `ANTHROPIC_BASE_URL`. The events are not sent when the CLI is configured for Amazon Bedrock, Google Cloud's Agent Platform, or Microsoft Foundry, so your Bedrock setup doesn't use the host.

Even on the Anthropic API or an LLM gateway, this telemetry is optional. Either `DISABLE_TELEMETRY` or `DO_NOT_TRACK` disables it, and `CLAUDE_CODE_DISABLE_NONESSENTIAL_TRAFFIC` turns off traffic to this host as well.